**Q: What exactly is Biomni, and who made it?**

Biomni is an AI agent for biomedical research, built by Stanford researchers on Anthropic's Claude Platform. An agent here means a system that plans and carries out multi-step tasks autonomously. Researchers use Biomni to automate complex biomedical workflows, and the range runs from literature reviews through bioinformatics analysis to the design of wet-lab experimental protocols. Anthropic's customer case study on Biomni says it expands research capabilities while maintaining expert-level accuracy. That case study lists Biomni as a small organization located in North America, files it under life sciences and beneficial deployments, and names the Claude Platform as the product it uses.